**Q: Will slides from Claude Opus 5 match our company deck style by themselves, or do I have to spell it out?**

Spell it out. Claude Opus 5 produces well-structured slide decks, but any specific style or template it needs to follow belongs in the prompt. If your decks always open with an agenda and use a fixed title format, for instance, describe those rules or include the template.

Spreadsheets work the same way. Claude Opus 5 generates and works with complex workbooks that have multiple sheets and non-trivial formulas. When your finance team expects a certain tab layout or naming convention, put that in the request along with the task itself, so the output follows your format.